The allow list at a property management firm worked for weeks, and then the maintenance-scheduling agent stopped matching its entry. The developer had keyed the authorization server's list on the `sub` claim, as he does for human users.

In a workload authorization grant, the JWT that a self-hosted Claude Managed Agents deployment trades for an access token, `sub` can change, so it is the wrong key. The authorization server identifies the agent by two claims taken together: `iss` and `agent_id`. That pair must name an agent that the deployment's operator listed for the server.

A claim that agents share is no substitute either, because it can't single out one agent and the deployment's users create agents themselves. The fix is to store each listed agent as an `iss` and `agent_id` pair and look up that pair on every request.